**Carrying effort and auto-compact settings over to a teammate**

When a role's effort level and auto-compact window should follow it into a Claude Code agent team, the teammate's display mode matters. An in-process teammate receives both from the subagent definition it was spawned from: the first through `effort`, under the frontmatter effort rules, and the second through `autoCompactWindow`, under that field's rules and only on Claude Code v2.1.296 or later. Split-pane teammates disregard `autoCompactWindow`. Agent teams, in which a lead session spawns separate Claude Code instances, remain an experimental feature gated by `CLAUDE_CODE_EXPERIMENTAL_AGENT_TEAMS=1`.